Plugin Marketplaces is a group of endpoints in the beta organization part of the Claude API reference. A plugin marketplace is where Plugins live, and every endpoint in the group sits under `/v1/organizations/plugin_marketplaces`. Five operations are offered: list marketplaces, get one marketplace, update one marketplace, validate a marketplace repository, and validate a marketplace archive.

```
GET  /v1/organizations/plugin_marketplaces
GET  /v1/organizations/plugin_marketplaces/{marketplace_id}
POST /v1/organizations/plugin_marketplaces/{marketplace_id}
POST /v1/organizations/plugin_marketplaces/validate_repository
POST /v1/organizations/plugin_marketplaces/validate_archive
```